**Am I right that Anthropic's 2026 Agentic Coding Trends Report says the familiar development stages disappear once agents write the code?**

No. The report says the stages of the traditional software development lifecycle (SDLC) remain, and what changes is how long a cycle takes. It puts the traditional SDLC at weeks to months per cycle and the agentic SDLC at hours to days per cycle. Anthropic credits three things with collapsing cycle time from weeks to hours: agent-driven implementation, automated testing and inline documentation. The report adds that monitoring feeds directly back into rapid iteration.